**Introspection methods on the TypeScript `Query` object**

`initializationResult()`, `reinitialize()`, `supportedCommands()`, `supportedModels()`, `supportedAgents()`, `accountInfo()` and `getContextUsage()` report on a session in the TypeScript Agent SDK. They belong to `Query`, which `query()` returns. The `detail` option of `getContextUsage()` is `'summary'` or `'full'`. `reinitialize()` re-sends the `initialize` control request for a fresh result in place of the cached one.

```typescript
initializationResult(): Promise<SDKControlInitializeResponse>;
reinitialize(): Promise<SDKControlInitializeResponse>;
supportedCommands(): Promise<SlashCommand[]>;
supportedModels(): Promise<ModelInfo[]>;
supportedAgents(): Promise<AgentInfo[]>;
accountInfo(): Promise<AccountInfo>;
getContextUsage(opts?: { detail?: 'summary' | 'full' }): Promise<SDKControlGetContextUsageResponse>;
```